**The log on our self-hosted Claude Managed Agents server shows no failed removal after I deleted a vault credential. We use Azure Key Vault. So the secret is unrecoverable now, right?**

Not necessarily. A clean removal covers only one of the two ways a secret can remain on a self-hosted Claude Managed Agents server. The other is a secret manager that keeps deleted secrets. In Azure Key Vault, and in AWS Secrets Manager too, a deleted secret can be recovered until its recovery period ends.

Until that period is over, count the secret as still existing, whether you archived the credential or deleted it. This differs from hosted Claude Managed Agents, where archiving a vault or credential purges its secrets.